**The `strategic_block` field**

`strategic_block` is a field that the `/demand-intake` skill in Anthropic's claude-for-legal repository writes to a demand letter's intake file. It shows how the user handled the skill's strategic questions and takes the value `answered`, `partial` or `skipped`. A companion field, `skipped_reason`, holds the user's reason if one was given and is null otherwise. After a skip, the file records:

```yaml
strategic_block: skipped        # answered | partial | skipped
skipped_reason: string | null   # captured if user provided one
```